Whenever a colleague connects a new client to Tomás's protected Model Context Protocol (MCP) server, he sends a chat message explaining which login service to use. He would like clients to find that out from the server itself.

MCP authorization covers this with Protected Resource Metadata (PRM), specified in RFC 9728, one of the standards that MCP builds on. In the OAuth flow for HTTP-based transports, a client that sends no token gets a `401` with a `WWW-Authenticate` header. It then fetches the PRM document from the MCP server and reads `authorization_servers` and `scopes_supported`.

For a server at `http://localhost:3000/mcp`, Tomás can check both responses without a token:

```bash
curl -i -X POST http://localhost:3000/mcp
curl http://localhost:3000/.well-known/oauth-protected-resource/mcp
```

The first command should print the `401`. The second should print the RFC 9728 document, which contains his server's URL and his issuer.